# Sizing `max_tokens` for Claude Opus 5.6

`max_tokens` (java, php: `maxTokens`; csharp, go: `MaxTokens`) caps the output of a Messages API request. A value tuned for an older model may be too tight on Claude Opus 5.6 even though the request succeeds.

**Compaction sets a floor.** Compaction, a beta feature, has the model write a summary of the conversation. Claude Opus 5.6 writes long summaries, and a low limit can truncate one or leave it out. Any request that can compact needs a limit of 16,000 or more.

**Effort raises that floor.** Effort is the level set in `output_config.effort`. At `xhigh` or `max`, a request that can compact needs at least 64,000. When effort is omitted, Claude Opus 5.6 uses `medium`. Claude Opus 5, 4.8, 4.7, 4.6 and 4.5, Claude Sonnet 5.5 and Claude Sonnet 5 defaulted to `high`, so code from those models drops a level unless it names `high` explicitly. Testing several levels is the other option.

```json
{
  "model": "claude-opus-5-6",
  "max_tokens": 16000,
  "output_config": { "effort": "high" },
  "messages": [{ "role": "user", "content": "..." }]
}
```

**The tokenizer counts differently.** Relative to Claude Opus 4.6, 4.5 and 4.1, identical text can cost up to about 35 percent more tokens. Leave headroom in `max_tokens`, in compaction triggers and in cost estimates, and verify client-side estimates with token counting.

**Old thinking adds to the input side.** Claude Opus 4.1 strips thinking blocks from earlier turns. Claude Opus 5.6 keeps them in context and counts them as input tokens, so a team leaving Claude Opus 4.1 has to include them when it works out how large a conversation is.